Doubling the token limit of an existing Messages request from 1024 to 2048 produces a second object in the Anthropic Java SDK, never an edit of the first. With no setters on request or response objects, the original that was built with `maxTokens(1024L)` holds on to its values, and changes to a builder don't reach anything already built. The conversion from a finished instance back to a builder is available on most request and response classes, though not on unions or enum-like classes. That conversion method is `toBuilder()`:

```java
MessageCreateParams modified = params.toBuilder().maxTokens(2048L).build();
```